**Unified Claude experience: organizations it excludes**

The unified Claude experience, which merges Chat and Cowork on web, desktop, and mobile, is generally available for Claude Enterprise with three exceptions. It is not yet available to organizations that use zero data retention for Claude Code, the HIPAA-ready configuration, or customer-managed encryption keys. An organization in any of these groups stays on its current configuration.